`ttft_ms` is an optional numeric field of `SDKPartialAssistantMessage`, the streaming partial message of the TypeScript Agent SDK. It reports the time to first token, measured in milliseconds. Only `message_start` events include it, and every other kind of stream event leaves it out. Because partial messages are emitted only when `includePartialMessages` is true, reading `ttft_ms` depends on that option as well.

```typescript
// Field of SDKPartialAssistantMessage
ttft_ms?: number; // Time to first token in ms, present only on message_start events
```